The Plugins API lets a Claude Enterprise organization handle its plugins from code. Through it, the organization can inventory the plugins it holds, publish new plugins and new versions from its own pipelines, and decide which version members are served. It can also control who can use each plugin, download a plugin's files for review, and check a Git marketplace before connecting it. Access is limited to Claude Enterprise. Claude Platform (Claude Console) organizations cannot call it, and neither can organizations with HIPAA readiness enabled.